Deciding which manual test cases to automate first is a question that Quality Supervisor, a Claude marketplace plugin for Qase, addresses by the manual QA time at stake. Cases in a Qase project are ordered by the time their automation would save, and each gets a recommended layer: e2e, API or unit. The listing calls this component `prioritizing-automation-candidates`.